# How to drop from fast mode to standard speed in Python

Claude's fast mode (`speed="fast"` in the Messages API) has its own rate limit. When you would rather get a standard-speed answer than wait for fast capacity, follow these steps with the Anthropic Python SDK.

1. Set `max_retries` to `0` on the fast request. The SDK skips its automatic retries, so a rate limit error reaches your code immediately.
2. Catch `anthropic.RateLimitError`. If the parameters contain `speed="fast"`, delete that key and send again. Otherwise, re-raise.
3. Handle other transient failures yourself. A `max_retries` of `0` also turns off retries for overloaded and internal server errors.
4. Re-raise status errors below 500, and resend the remaining status and connection errors a bounded number of times.

```python
import anthropic

client = anthropic.Anthropic()


def create_message_with_fast_fallback(max_retries=0, max_attempts=3, **params):
    try:
        return client.with_options(max_retries=max_retries).messages.create(**params)
    except anthropic.RateLimitError:
        if params.get("speed") == "fast":
            del params["speed"]
            return create_message_with_fast_fallback(max_retries=max_retries, **params)
        raise
    except (
        anthropic.APIStatusError,
        anthropic.APIConnectionError,
    ) as error:
        if isinstance(error, anthropic.APIStatusError) and error.status_code < 500:
            raise
        if max_attempts > 1:
            return create_message_with_fast_fallback(
                max_retries=max_retries, max_attempts=max_attempts - 1, **params
            )
        raise


message = create_message_with_fast_fallback(
    model="claude-opus-5-5",
    max_tokens=1024,
    messages=[{"role": "user", "content": "Hello"}],
    speed="fast",
    max_retries=0,
)
```

In this function, `max_retries` governs the SDK's own retries, while `max_attempts=3` bounds the resends that the function performs for server and connection errors.

Account for one side effect if you use prompt caching, which reuses a previously processed prompt prefix. Cached prefixes are not shared between speeds, so the standard-speed request misses the cache that fast requests built. Removing `speed` also does not apply on Claude in Microsoft Foundry, where the deployment determines the speed.